A missing expiry field and an expiry of `None` can describe the same kind of Claude Files API file: one uploaded with no expiry. Which form appears depends on how the request was made. Sending the `files-api-2025-04-14` beta header returns the field only for files whose expiry is set. Calling `client.files` header-free in the Anthropic Python SDK (0.124.0 or later) yields `None` for such files instead. The field in question is `expires_at`.